A courier asked Claude for a Home Screen tile showing conditions where she is working. It seems to know her part of town but not her street.

Her tile is a custom widget in Claude for iOS, in beta on the Pro, Max, and Ultra plans, and it is using the default precision. By default, the location a widget uses is rounded to about one kilometer. To give the widget her exact location, she turns on Exact location on the widget's page.

The location can also leave the device. A widget that uses location can send it to Claude and to the sites she allowed, and it can do so even while the Claude app is closed. The widget waits for her to tap "Allow" in the Claude app before it uses location in the first place.